Two engineers on a veterinary clinic's booking assistant disagree during code review. Their Ruby code assigns a new list to `runner.params[:messages]`, and one of them believes this always makes the app responsible for the conversation record. The other thinks nothing changes.

The answer depends on where the line sits. In the Anthropic Ruby SDK's tool runner (beta), the helper that loops over Claude's tool calls, taking over message history means that your code manages the messages in place of the runner. Reassigning `runner.params[:messages]` does that only inside an `each_message` or `each_streaming` block. Calling `feed_messages` from inside one of those blocks takes over too.

Outside those blocks, the reassignment is not a takeover. If the clinic's code steps with `next_message`, the turn's assistant message and tool result are already appended when the call returns, and a `feed_messages` call between steps leaves the runner in charge.